**Q: I'm a regular developer in our Claude organization. Can I switch on PR Steward myself?**

Only if you hold one of two kinds of access. Turning on PR Steward requires either an Owner role or the Claude Ship Admin permission in your Claude organization. Claude Ship is the group of agents that PR Steward belongs to, alongside Code Review and Claude Approvals. Without the role or the permission, ask an Owner or a Claude Ship admin to do the setup. PR Steward, which pushes fixes to GitHub pull requests for failing checks, merge conflicts, and review feedback, is in public beta and needs a Team or Enterprise plan.